A company that builds a product on Microsoft Azure, and whose customers reach Claude through that product, might expect to link its Azure subscription to its Anthropic organization on its own. That is the wrong route for this case. The company's Anthropic account team does the linking, and what it links is the Foundry organization. The rule covers companies whose own customers use Claude through a product on Claude in Microsoft Foundry.